**Are batch types filed under beta in Claude's Java SDK?**

I remember batch processing as a beta thing, so I went digging through `com.anthropic.models.beta.messages` for it. Wrong place?

**Answer:** Yes, look on the non-beta side. Batch API imports in the Claude API Java SDK start with `com.anthropic.models.messages.batches`, a subpackage of the non-beta messages package. It holds `BatchCreateParams`, `BatchResultsParams`, `MessageBatch` and `MessageBatchIndividualResponse`.

```java
import com.anthropic.models.messages.batches.BatchCreateParams;
import com.anthropic.models.messages.batches.BatchResultsParams;
import com.anthropic.models.messages.batches.MessageBatch;
import com.anthropic.models.messages.batches.MessageBatchIndividualResponse;
```

The trailing `.batches` segment is required. Java wildcard imports don't reach into subpackages, so `import com.anthropic.models.messages.*;` alone won't bring these four classes in.